**Troubleshooting: events missing after messaging a Claude Managed Agents session (Java)**

**Symptom.** A Java program sends a message to a session, the running instance of an agent in the beta Claude Managed Agents API. It then starts reading the session's server-sent events (SSE) stream, and the earliest activity never shows up.

**Typical code.**

```java
client.beta().sessions().events().send(session.id(), EventSendParams.builder()
    .addEvent(BetaManagedAgentsUserMessageEventParams.builder()
        .addTextContent("Review the auth module")
        .build())
    .build());

try (var stream = client.beta().sessions().events().streamStreaming(session.id())) {
    // read events
}
```

**Cause.** The send call is well formed: a user message reaches a session as an event, built with `BetaManagedAgentsUserMessageEventParams`, attached to `EventSendParams` by `addEvent`, and passed with the session ID to `client.beta().sessions().events().send(...)`. The order is the problem. A stream delivers nothing that occurred before it opened, so any event falling between the send and the `streamStreaming` call is absent from it.

**Fix.** Follow the stream-first pattern by moving the send inside the block that holds the open stream.

```java
try (var stream = client.beta().sessions().events().streamStreaming(session.id())) {
    client.beta().sessions().events().send(session.id(), EventSendParams.builder()
        .addEvent(BetaManagedAgentsUserMessageEventParams.builder()
            .addTextContent("Review the auth module")
            .build())
        .build());
    // read events
}
```

**Related compile problem.** If the compiler cannot find either params class, check the imports. The Anthropic Java SDK keeps both in the `events` package beneath `sessions`, not in `com.anthropic.models.beta.sessions` itself, where `SessionCreateParams` lives.

```java
import com.anthropic.models.beta.sessions.events.BetaManagedAgentsUserMessageEventParams;
import com.anthropic.models.beta.sessions.events.EventSendParams;
```